Every merge to a law firm's contract-drafting plugin produces a build, and the developer wants testers to check each one before the lawyers receive it. Her workaround is a second copy of the plugin for testing.

The Claude Enterprise Plugins API supports this release flow with a pin, which fixes the version members are served. While an organization-owned plugin is pinned (`served_version_pinned: true`), a new version uploaded through the API or stored by a Git synchronization is kept and advances `latest_version_id`, the pointer to the newest version. It is not served until someone chooses it.

Her pipeline can upload each build with `POST /v1/organizations/plugins/{plugin_id}/versions`, test it, and then promote it by setting `served_version_id` with `POST /v1/organizations/plugins/{plugin_id}`. Once pinned, the plugin cannot be unpinned.